A clinical terminologist must store extracted findings in a coded vocabulary, including whether each was denied, when it applied and whom it concerned. He needs to know which attributes should hold that context.

The clinical-note-extract skill in Anthropic's anthropics/healthcare repository captures that context on three independent assertion axes: `presence`, `temporality` and `experiencer`. According to the skill's assertion-classes reference, these map directly to SNOMED CT situation-with-explicit-context attributes. The reference names three: 408729009 finding context, 408731000 temporal context and 408732007 subject relationship context. Consider "Father may have had Huntington's.", which the skill codes as `possible`, `historical`, `family_member`. The hedge, the past timing and the relative are already held as separate values, so the terminologist starts from three fields and has three named SNOMED CT attributes to map them to.